Tomás, a student new to the command line, followed a tutorial to set `API_TIMEOUT_MS` for Claude Code. He pressed Enter, saw nothing but a fresh prompt, and typed the line three more times in case it had failed.

Silence is the normal result, because a successful assignment of an environment variable produces no output. The way to check is to print the variable, and it has to be done in the same shell where it was assigned. The command depends on the shell.

On macOS, Linux or WSL:

```bash
echo $API_TIMEOUT_MS
```

In Windows PowerShell:

```powershell
echo $env:API_TIMEOUT_MS
```

In Windows CMD:

```batch
echo %API_TIMEOUT_MS%
```

Tomás runs the first one on his Linux machine, sees `1200000`, and then starts `claude` from that window.